A coworking space has added bookable rooms, and operations engineer Sam needs code that sees the bookable entries under a linked calendar, looks one up, adds a new one and removes an old one.

Zoom's endpoints call these entries calendar resources, and they sit under a calendar service. The partner-built Zoom plugin in Anthropic's knowledge-work-plugins repository lists their granular OAuth scopes, the permission strings for individual API endpoints, in `granular-scopes.md`:

| Endpoint | Scope |
|---|---|
| List calendar resources by calendar service | `zoom_rooms:read:list_calendar_resources:admin` |
| Get a calendar resource by ID | `zoom_rooms:read:calendar_resource:admin` |
| Add a calendar resource to a calendar service | `zoom_rooms:write:calendar_resource:admin` |
| Delete a calendar resource | `zoom_rooms:delete:calendar_resource:admin` |

All four Zoom Rooms calendar resource scopes are admin-only, with no `:master` variant listed. Sam records two separate read scopes, since listing uses `list_calendar_resources` and fetching by ID uses `calendar_resource`.